`adaptive` and `enabled` are two thinking types in the Anthropic PHP SDK, and the model determines which one to send. With `['type' => 'adaptive']`, Claude decides when and how much to think. It is the mode for Claude Fable / Mythos 5/5.1/5.2, Opus 4.6+ and Sonnet 4.6+. Older models take `['type' => 'enabled', 'budgetTokens' => N]`, where N is at least 1024 and below `maxTokens`.

```php
thinking: ['type' => 'adaptive'],                        // Opus 4.6+, Sonnet 4.6+, Fable / Mythos 5/5.1/5.2
thinking: ['type' => 'enabled', 'budgetTokens' => 1024], // older models
```